**Q: I use a screen reader in the terminal. Has Claude Code done anything to make its output less noisy to listen to?**

Claude Code 2.1.200 made three improvements to screen-reader output. First, decorative glyphs are hidden, so purely ornamental characters are left out. Second, the symbols in the transcript are read as short labels. Third, nested tables are read as lines in the form `Header: value.`, which pairs each value with its header. All three are listed together in the changelog for 2.1.200, so that is the version in which they arrived.